**Is it safe to read the email straight off every Claude Academy enrollment?**

*Every record I've seen from the Admin API is a user, so I access the email field without any check. A reviewer flagged it. Overcautious?*

Your reviewer is right. Each Claude Academy enrollment has an `actor` object, and an actor of type `user_actor` carries `user_id` and `email_address`. Anthropic can add other actor types, so check that `actor.type` is `user_actor` before reading the actor's other fields. In the Python SDK, for a Claude Enterprise organization:

```python
client = anthropic.Anthropic()

enrollments = client.organization.academy.enrollments.list(
    order_by="updated_at", order="asc", limit=1000
)

for enrollment in enrollments:
    if enrollment.actor.type == "user_actor":
        print(enrollment.actor.user_id, enrollment.actor.email_address)
```